The main model behind a bike-share rebalancing agent handles long-running jobs fine, yet requests started failing once the developer declared the wait tool. The Claude Messages API returns a 400 error containing `uses async tools, which that model does not support`.

The culprit is the `fallbacks` list. A request counts as using async tools when it has the wait tool, a running result, or a late result, and at least one of this request's fallback models doesn't support them.

Check every entry in the list. Each model without async tool support must either be removed or be replaced with a model that has it. Supported entries can stay as they are. If the cleanup leaves no model in the list, omit `fallbacks` from the request entirely.